Getting the assistant's words out of a Claude API response means choosing a block by its type, because a reply can also hold other kinds of blocks, such as `thinking` blocks. You also want a fallback value for replies without any text. With the Anthropic Python SDK, both needs are met by filtering `response.content` on `b.type == "text"` and passing that generator to `next` with `""` as the default.

```python
text = next((b.text for b in response.content if b.type == "text"), "")
```